**Briefing: buying Glean through the Claude Marketplace**

*What the product is.* Glean appears in the Claude Marketplace as a partner product under the heading "Context platform for enterprise AI | Powered by Claude." Its listing says that it turns company context into answers and action by way of two products, Glean Assistant and Glean Agents.

*How it is bought.* Glean is available through the Claude Marketplace, where its page carries a "Request to buy" option. An organization that already has an Anthropic commitment can apply that commitment to the purchase. The listing invites organizations to contact the team to find the right path for them.

*How it reaches Claude.* Two components deal with models. Glean Model Hub provides access to Claude models. Glean Intelligence decides which model handles which task, and the listing names two criteria for the match: performance and cost.

*What teams can see.* Besides matching tasks to models, Glean Intelligence gives teams visibility into AI usage. The listing groups Model Hub and Glean Intelligence under one heading, "Get the right model for each task."

*Points for a buyer.* A buyer can check first whether the organization holds an existing Anthropic commitment, because one can be applied to Glean. For questions about model access, model selection and usage visibility, the relevant names are Glean Model Hub and Glean Intelligence.